An invitee who lets 21 days pass without accepting an invitation to a Claude Team or Enterprise organization has to be invited again, because the email invitation has expired. To get a fresh invite to that person, open Organization settings, go to Members, and switch to the tab labeled "Pending." Locate the member there and choose to resend the invite.